`hz-immersive-designer` is an agent skill in Meta VR, a plugin in the Claude marketplace for Meta VR and Horizon OS development. It guides the design of comfortable, intuitive VR/MR experiences for Meta VR and Horizon OS. The topics it covers are comfort guidelines, interaction patterns, spatial layout and accessibility. UX design review is one of its stated uses.